New to her team, Aiko is sketching a Linux app for remote choir rehearsals. She wonders whether she must open a connection herself before participants' apps can trade cue messages, and when that connection ends.

She does not have to open one. The Zoom plugin in anthropics/knowledge-work-plugins describes the lifecycle of the Zoom Video SDK command channel, the feature for custom data exchange between participants in a session, in five steps on Linux:

1. Calling `joinSession()` connects the command channel automatically.
2. The callback `onCommandChannelConnectResult(true)` fires when the channel is ready.
3. Commands go out with `sendCommand(nullptr, msg)` for a broadcast or `sendCommand(user, msg)` for one user.
4. Commands arrive through the `onCommandReceived(sender, command)` callback.
5. The channel disconnects when the participant leaves the session.

Aiko's app therefore joins, waits for the ready callback, and exchanges cues until it leaves.